Uncommitted and unstaged changes are what some git commands put at risk, so one Claude Code mod lists the affected files before letting those commands run. Files with unstaged changes appear when Claude tries `git checkout -- .` or `git restore .`. Files with uncommitted changes, read from `git status --porcelain` and accompanied by `git diff --shortstat`, appear when Claude tries `git reset --hard`. The mod that produces these reports is Blast Radius, from anthropics/claude-code-playground.